`org_cowork_mcp_always_allow_enabled` is an activity type returned by `GET /v1/compliance/activities` in the Claude Compliance API. It records that the "Always allow" option for connector tools in Cowork was enabled for the organization. With that option on, a member can approve a connector tool that can make changes one time and have its later uses allowed automatically. The setting has no effect on read-only connector tools.